**Q: A coworker mentioned "mods" for Claude Code. What exactly is a mod?**

A mod is a plugin that changes how Claude Code looks and behaves. Its code is a set of event handlers written in JavaScript or TypeScript. Claude Code calls a handler when a matching event happens, for example when a tool call is made, when you submit a prompt, or when a part of the interface is being drawn.

Each handler has three options for the event it receives: it can watch the event, change it, or take it over. The handlers are functions that run inside Claude Code, and a mod runs with your permissions, so install mods only from authors and marketplaces you trust.